An IT administrator has been asked whether a marketplace addition for Claude would reach the systems her engineering department already runs. Her department works in GitHub, Jira and TestRail, and a sister team uses Polarion. She needs to compare that inventory with what the product says it covers.

The Claude marketplace listing for Ketryx gives her the names to check. It says that Ketryx MCP answers compliance questions across a user's entire toolchain, and it spells that toolchain out as six systems: Jira, JAMA, GitHub, TestRail, Polarion, and Azure DevOps. All four of the tools on her list appear among the six, and the remaining two are JAMA and Azure DevOps. By the listing's account, Ketryx MCP gives AI tools direct access to unified compliance data, and a compliance question gets instant, auditable answers across those systems.